A computer science student wants to change how one of the text-drawn animals on her desk gadget moves, and she isn't sure which file to open first. She has cloned Anthropic's claude-desktop-buddy repository, the ESP32 firmware for an example desk pet that reacts to the Claude desktop apps.

Three entries in the `src/` folder divide that work:

```
src/
  main.cpp       — loop, state machine, UI screens
  buddy.cpp      — ASCII species dispatch + render helpers
  buddies/       — one file per species, seven anim functions each
```

A species is one of the eighteen ASCII pets. Its file in `buddies/` holds seven animation functions, matching the states sleep, idle, busy, attention, celebrate, dizzy and heart, so her edit to one animal starts there. ASCII species dispatch and the render helpers are in `buddy.cpp`, while the loop, the state machine and the UI screens live in `main.cpp`.